Searching a response from a supported Claude model for invisible characters will not reveal the mark that identifies it as AI-generated, because that mark puts no hidden characters into the text. It contributes no additional tokens to the output either. This mark is Anthropic's text watermark, which is carried by the generated text without either kind of addition.